A code reviewer named Tomás returns to work on a pull request by choosing the old Claude Code conversation from a list, then notices that its earlier `auto` mode is gone. That list is the session picker, which opens at launch with `claude --resume` alone, with `claude --from-pr <number>`, or with a name matching more than one session.

A session chosen there starts in the permission mode a new session would get from the same command line. Plan mode is the only stored mode that comes back, and passing `--permission-mode`, `--dangerously-skip-permissions` or `--fork-session` prevents even that. A deny rule removing `ExitPlanMode`, or `permissions.denyInsteadOfPrompting` being on, can also stop it.

To get `auto` restored, Tomás can skip the picker with `claude --resume <session-id>`, provided his account still meets the auto mode requirements.